**What a listing reveals about each API key**

A report on an organization's Claude API keys can draw on each key's identifier (`id`, such as `apikey_01BcDeFgHjKmNpQrStUvWxYz`), its label (`name`), two timestamps (`created_at` and `expires_at`) and its creator (`created_by`, holding `id` and `type`). The object also carries `key_type`, `status`, `partial_key_hint`, `principal`, `scope`, and `type` with the value `"api_key"`. All of these appear on the entry in the `data` array of the example response for List API Keys, the beta endpoint `GET /v1/organizations/api_keys`.